**I got a resumption token from a normal Claude call on Amazon Bedrock. Can I bundle the follow-up into a batch inference job? And would message threads help there?**

Neither option is open. A resumption token is what Resumable Messages (beta) returns so that a stopped turn can be continued, and a request inside an Amazon Bedrock batch inference job can't send one. Such a request doesn't receive a token either. This holds for both `bedrock-mantle` and `bedrock-runtime`, so send the resuming request outside a batch job. Message threads are not available on Amazon Bedrock at all, and enabling or disabling Resumable Messages makes no difference to that.